`workflow_run.created` says that a workflow run exists in Claude Managed Agents (beta), not that it has started. The start is reported by `workflow_run.status_running`, which can arrive a while later. For a run that is idle from the start, `workflow_run.status_idle` might come first instead. A status event follows creation, with one exception: after an interrupt it might not. These events appear for agents with dynamic workflows turned on.